An agency developer called Bram wants a "put it back" button in the dashboard where clients preview copy changes an agent made to their site files. The button gets clicked after the run is over. File checkpointing in the TypeScript Claude Agent SDK covers this if he stored `sessionId` and `checkpointId`, the user message UUID that acts as the restore point, from a run that had checkpointing enabled. His handler starts a new `query()` that resumes the session:

```typescript
const opts = {
  enableFileCheckpointing: true,
  permissionMode: "acceptEdits" as const,
  extraArgs: { "replay-user-messages": null }
};

const rewindQuery = query({
  prompt: "", // Empty prompt opens the connection
  options: { ...opts, resume: sessionId }
});

for await (const msg of rewindQuery) {
  await rewindQuery.rewindFiles(checkpointId);
  break;
}
```

The empty prompt opens the connection, and spreading `opts` keeps `enableFileCheckpointing: true` on the resumed query. He calls `rewindFiles()` inside the loop and breaks straight afterward. Only local files are tracked; remote or network files are not.